The example for `anthropic_beta_organization_webhook` in the Anthropic Terraform provider's documentation subscribes an organization webhook endpoint to two event types through `enabled_events`. They are `user_profile.enforcement_action_opened` and `user_profile.enforcement_action_resolved`. The example also sets `url` to a placeholder HTTPS address and gives the endpoint a sample label in `name`.

```terraform
resource "anthropic_beta_organization_webhook" "example_beta_organization_webhook" {
  enabled_events = [
    "user_profile.enforcement_action_opened",
    "user_profile.enforcement_action_resolved",
  ]
  url  = "https://example.com/anthropic-webhooks"
  name = "Enforcement actions"
}
```